**`outputStyle` in the Python Claude Agent SDK**

`outputStyle` names the output style to activate, an output style being a saved set of instructions that changes Claude's role, tone, and output format. The Python Claude Agent SDK sets it through the `settings` option. `settings` accepts a JSON string or a path to a settings file that sets `outputStyle`. The JSON string form looks like this:

```python
from claude_agent_sdk import ClaudeAgentOptions

options = ClaudeAgentOptions(settings='{"outputStyle": "Explanatory"}')
```